Getting Contract review's usage counted under `CC-4410` ends with one request that labels the project, but three things come earlier. You locate the `cost_code` category among your organization's tag keys. If that key takes only listed values and `CC-4410` is missing, you add it. Next you obtain the claude.ai project's ID. The final request sets the Claude Enterprise project tag (beta) through the Admin API, and reporting under the value follows.